**Why Claude reads freely but pauses before moving a file**

Ask Claude in chat to find an email in your personal Outlook and it simply does it; ask it to move a OneDrive file or send a message and it checks with you first. Any send, create, change, move or delete gets that check, except in the "Skip all approvals" and "Automatically approve" modes. To alter how a particular tool behaves for your personal Microsoft account (Free, Pro, Max and Ultra plans), open the Microsoft 365 connector's Tool permissions.